`CODE_OF_CONDUCT.md` in anthropics/claude-tag-plugins gives five examples of behavior that contributes to a positive environment for the community:

- Showing empathy and kindness toward other people.
- Respecting differing opinions, viewpoints and experiences.
- Giving constructive feedback and gracefully accepting it.
- Accepting responsibility, apologizing to those affected by one's mistakes, and learning from the experience.
- Focusing on what is best for the overall community, not just for individuals.

These examples appear under the heading "Our Standards".